Recommendations drawn from a seller's own Amazon data, rather than generic advice, are what one Claude marketplace plugin says it delivers when the seller asks about sales, inventory or how listings are performing. By its own description, each action goes to the seller for review and approval, with no need to return to Seller Central. The plugin making these claims is Amazon Selling Partner, which is currently in beta.